**Sonnet 5.6 + Amazon Bedrock + async tools. Supported?**

No. On Amazon Bedrock, Claude Sonnet 5.6 is one of four models left off the list for async tools on the Messages API, along with Claude Fable 5.2, Claude Mythos 5.2, and Claude Opus 5.6. Async tools let an application answer a slow tool call as still running and send the result afterward.

The ten models that Amazon Bedrock does support are Claude Fable 5.1, Claude Fable 5, Claude Mythos 5.1, Claude Mythos 5, Claude Opus 5.5, Claude Opus 5, Claude Opus 4.8, Claude Sonnet 5.5, Claude Sonnet 5, and Claude Haiku 5.5.

Amazon Bedrock (bedrock-runtime) has a separate list that includes Claude Sonnet 5.6, but only through InvokeModel, not Converse, and not in AWS GovCloud.